Yesterday a genealogy site sent Claude a large set of family-history summaries as one group of requests. Today's script must pick up the output, and its author has two questions: when is it ready, and can every entry be read as a message?

With Message Batches in the Anthropic Python SDK, a batch has been processed once its `.processing_status == 'ended'`. From then on, `client.messages.batches.results(batch_id)` gives access to the results, which the script iterates entry by entry. Test `entry.result.type == "succeeded"` first, and read `entry.result.message.content` only for entries that pass.

```python
import anthropic

client = anthropic.Anthropic()
batch_id = "batch_abc123"
result_stream = client.messages.batches.results(batch_id)
for entry in result_stream:
    if entry.result.type == "succeeded":
        print(entry.result.message.content)
```

The `'ended'` status describes the batch as a whole, while the `"succeeded"` check applies to each individual entry.